Must someone travel to every hospital, or can the data be checked from a desk? A founder planning his company's first drug trial asks this while reading a protocol draft made with the clinical-trial-protocol skill, part of Anthropic's anthropics/life-sciences GitHub repository.

The skill's guidance for protocol Section 10.7 Clinical Monitoring allows either method or both. The monitoring approach is described as on-site monitoring and/or central monitoring. On-site monitoring takes place through visits to the study site, while central monitoring is remote review of the electronically entered data.

How intense the monitoring should be depends on the risk level of the study. The skill ties this risk-based approach to a named document, the FDA guidance "Oversight of Clinical Investigations — A Risk-Based Approach to Monitoring". The founder's monitoring plan therefore states which approach applies and scales the intensity to his trial's risk.